**Q: How does coding agent adoption vary by company size, and how many organizations skip AI agents altogether?**

The survey table in Anthropic's 2026 State of AI Agents Report shows adoption rising with size. Use of coding agents across the software development lifecycle (SDLC) stood at 73% for startups and small and mid-sized businesses (SMBs), 86% for mid-market companies and 91% for enterprises, with 86% overall. Non-use ran the other way. In total, 14% of organizations chose the response "We don't use AI agents at my organization, coding or otherwise." That answer came from 27% of startups and SMBs, 15% of mid-market companies and 9% of enterprises.